Coaching questions, rather than a finished document, are what a site director receives after a draft risk assessment is reviewed by one custom Claude skill. The skill compares the draft with the legislation and judges whether the controls are specific enough for that site, and its questions address the gaps. "The director of the site still needs to do all the work; they have just been provided direction," said IT Manager Regan Marshall. The skill was built for Children's Services at YMCA South Australia.